**Q: We never generated a CA ourselves; the tunnel's setup step made it. Now `data/` is gone with no backup. What do I copy in? (Claude Enterprise MCP tunnel, Docker Compose.)**

On the first host, you run setup instead of copying. With a certificate authority (CA) that setup created, the repair is to run setup with a new token there, which starts with an Owner creating a setup token for the tunnel.

Copying applies in the other situations. Your own CA gets copied in on the first host. Your own server certificate gets copied in on any host. An added host that doesn't use your own server certificate copies the certificate from the first host. Research preview tunnels need release 3.0.0 or later for this repair.